`state`, `workspaces`, and `header_names` are three top-level fields in the example response of the Claude API's Retrieve a Telemetry Destination endpoint, which reads an organization's OpenTelemetry destination. Both `state` and `workspaces` are objects with a `type` key, shown as `"enabled"` and `"all"` respectively. `header_names` is an array of strings.

```json
"header_names": [
  "string"
],
"state": {
  "type": "enabled"
},
"workspaces": {
  "type": "all"
}
```